**Q: Before my team invests in packaging our Claude Code setup as plugins, has Anthropic said whether it plans to stick with this format?**

It has. In the October 9, 2025 announcement that launched Claude Code plugins in public beta, Anthropic wrote: "Moving forward, plugins will be our standard way to bundle and share Claude Code customizations, and we'll continue to evolve the format as we add more extension points." Extension points are the ways to customize Claude Code, and the ones named at that time were slash commands, agents, MCP (Model Context Protocol) servers, and hooks. Anthropic therefore committed to plugins as its standard while also saying that the format would keep evolving.